Every night, an alert fires at a vendor of classroom-scheduling tools. A cron job requests the newest list of customers who qualify for Anthropic's safeguards program and receives a 404, then tries to flag a customer as qualifying and receives a 403.

Whether these errors matter depends on how the vendor's customers join Enterprise Frontier Safeguards (EFS) on Claude Platform. If the customers apply to Anthropic directly, the vendor doesn't get the eligibility list and doesn't mark customers. In that case the 404 error on the newest list version and the 403 error on a mark are both expected, and neither needs a fix. The vendor can remove those calls from the job.

If the vendor's customers don't apply directly, a 403 error on a request that marks a customer goes to the vendor's Anthropic account team.